**I've always set a low temperature for steadier answers. Now Claude Opus 4.7 gives me a 400 through the OpenAI SDK. What's wrong?**

The low value itself is the cause. In Claude's OpenAI SDK compatibility layer, Claude 4.7 and later models, along with Claude Mythos Preview, return a 400 error for any `temperature` under 1. On those models `top_p` is restricted too: every value except `0.99` produces the same error. The fix is to leave both fields out. With an OpenAI Python `client` pointed at `https://api.anthropic.com/v1/`:

```python
response = client.chat.completions.create(
    model="claude-opus-4-7",
    messages=[{"role": "user", "content": "Who are you?"}],
)
```